A Terraform `removed` block lets you stop managing a Claude Tag channel or Bundle target while keeping it in Claude Tag. A Bundle target is the attachment of a Bundle to a channel or workspace. The command `terraform state rm` is an alternative, provided you run it before you delete the resource block. Either route avoids a destroy, which would remove the channel or detach the Bundle. The Claude Tag API is a beta available to Claude Enterprise organizations only.